`client.organization.users.update` in the Anthropic Python SDK sends `POST /v1/organizations/users/{user_id}` to the Claude Admin API, which sets a Claude Enterprise member's role. Two values are assignable: `user`, a standard member, and `managed`, a member whose permissions come from the custom roles attached to their groups. Every update needs the `write:members` scope, and a change to `managed` needs `write:rbac_groups` as well.

```python
import anthropic

client = anthropic.Anthropic()

user = client.organization.users.update("user_01AbCdEfGhIjKlMnOpQrSt", role="managed")

print(f"id: {user.id}")
print(f"role: {user.role}")
```